The research preview tunnel response is the starting point for certain Claude Enterprise MCP tunnels when a credential leaks. Three signs on the tunnel's page identify them: a **Beta** badge, a **Beta token**, or the absence of a **Connect tokens** section. Any one of these signs is sufficient. Looking for them is the first check to make when choosing a response, ahead of the check for a wider compromise.